Vylo is a meeting-memory product listed in the Claude marketplace, where it carries the tagline "Your meeting memory". According to its listing, Vylo records the user's meetings and writes clean English notes from them. The listing says it does this across 18+ Indian languages, so the notes come out in English while the language coverage spans more than eighteen languages of India.